The browser code check is the last step of Claude apps gateway sign-in from the Claude Code VS Code extension, which requires Claude Code v2.1.316 or later and a gateway URL set on your computer. A page opens in your browser and displays a code, while the extension's chat panel displays one too. If the two codes match, continue and sign in with your work account. If they don't match, close the page and tell your administrator.